**`forceLoginOrgUUID`: API keys and `allowedAdminConsoleOrgUUIDs`**

`forceLoginOrgUUID`, the Claude Code managed setting that makes a computer follow an organization's Enterprise Admin Console and refuse other organizations, comes with two deployment notes. Administrators should ask developers to remove their Anthropic API keys first, because with this key in place Claude Code doesn't start a session that has an API key. And on a computer that uses `allowedAdminConsoleOrgUUIDs`, that setting should stay, in place of `forceLoginOrgUUID`.